One short user greeting is the whole conversation in Anthropic's sample `curl` request that authenticates with the access token from an `ant` CLI login. The payload names a model, `claude-opus-5-6`, gives the number 256, and includes one turn reading `"hi"` from the `user` role. These values sit in the fields `model`, `max_tokens` and `messages`, and `curl` passes the JSON through `-d` to the Claude Messages API at `https://api.anthropic.com/v1/messages`.

```bash
-d '{
  "model": "claude-opus-5-6",
  "max_tokens": 256,
  "messages": [{"role": "user", "content": "hi"}]
}'
```